Someone who wants to know how a change to the Model Context Protocol (MCP) will be judged needs a different reference from someone asking how servers and clients are built. The second question belongs to the specification's architectural design principles. The first, which covers evaluating proposals, weighing tradeoffs and evolving the protocol, belongs to the MCP design principles, and these apply both to extensions and to Specification Enhancement Proposals (SEPs).